**Q: "Commit" in Tres Finance: what does it mean?**

In Tres Finance, a Commit is the step that pulls on-chain data into the platform. It applies to the wallets already onboarded to the org, and it works by running the platform's data-collection pipeline for each of those wallets. Uploading a wallet registers it in Tres, and the commit is what makes Tres actually fetch the on-chain state. In the TRES Finance plugin for Claude Code, the skill that triggers this step is tres-data-collection-commit. Depending on the mode chosen, a commit brings in full transaction history plus current balances, or current balances alone.